Section 4, "Legal Entitlement", of the Anthropic Terraform project's Individual Contributor License Agreement (CLA) v2.2 has contributors represent that they are legally entitled to grant the license. Where an employer has rights to intellectual property the contributor creates that includes the contributions, the contributor represents one of three things: that they have received permission to contribute on that employer's behalf, that the employer has waived such rights for the contributions, or that the employer has executed a separate Corporate CLA with Anthropic, PBC.